Pattern-matching rules allow or deny a group of actions at once in your own authorization service, the policy engine that controls access to self-hosted Claude Managed Agents in place of the built-in roles. Release 0.20.0 renames some actions and splits others, so review every such rule before upgrading the servers. One concrete case: a rule that permits every `list` action lets people read each other's memories in 0.20.0.